# Enforcement on Claude Platform user profiles

A user profile is the record that an organization creates on Claude Platform for each of its end customers, identified by an ID that starts with `uprof_`. Anthropic can place an enforcement action on such a profile. The term covers two measures, a restriction and a ban. As long as the action stays open, Anthropic can refuse some or all of the inference requests that carry that profile's ID. The effect is limited to that one profile, and requests from the organization's other end customers aren't affected.

The two measures differ in scope and duration. A restriction limits how Anthropic serves the end customer until the restriction ends, and some of the customer's requests might still succeed in the meantime. A ban means that Anthropic has stopped serving the end customer where the ban applies and doesn't plan to serve them there again. Bans carry no end date, and the end customer has no way to clear one.

Two fields expose this state, `enforcement_status` and `enforcement_actions`. Both appear on every user profile in a create, retrieve, update, or list response. The first condenses the open actions into a single value:

* `unrestricted` means that the profile shows no open action.
* `restricted` means that one or more actions are open and none of them is a ban.
* `banned` means that a ban is open.

A `restricted` status isn't always a reason to cut the customer off. When the restriction has an end date, the organization doesn't need to stop serving the end customer, and a restriction of that kind might cover only some models.